An AWS-based team that wants OpenTelemetry spans for its Managed Agents requests, such as events sent to a session, has one listed option among the three AWS offerings. Neither Bedrock variant qualifies, because Amazon Bedrock and Amazon Bedrock (bedrock-runtime) each name only the Messages API for the Anthropic SDK's tracing. The offering that names Managed Agents alongside the Messages API, for every model, is Claude Platform on AWS.